`compose.config.yaml` is the settings file of a self-hosted Claude Managed Agents server that runs under Docker Compose. It sits next to `docker-compose.yml` in the extracted release archive. A Kubernetes deployment keeps the same YAML settings somewhere else: they are the `server.config` value of the server Helm chart, and you change them by editing your Helm values file.